Static content shared on screen calls for 1-5 fps in Zoom RTMS, while animations call for 15-30 fps. Three codecs are available for the stream, coded 5 for JPG, 6 for PNG and 7 for H.264, along with four resolutions coded 1 to 4: SD, HD 720p, FHD 1080p and QHD 2K. For slides, the RTMS media-types reference in the Zoom plugin for Claude picks JPG at HD and one frame per second, in an object named `deskshareParams`:

```javascript
const deskshareParams = {
  codec: 5,
  resolution: 2,
  fps: 1
};
```